# Reference card: models, status and setup for OpenAI SDK compatibility

**What it is.** OpenAI SDK compatibility is a layer on the Claude API that accepts calls from an official OpenAI SDK, so existing code can evaluate Anthropic models after a handful of edits.

**Status.** The feature is stable on the Claude API. Anthropic means for it to stay fully functional with no breaking changes, but gives priority to keeping the native Claude API reliable and effective.

**Supported model IDs, by family**

| Family | Model IDs |
|---|---|
| Fable | `claude-fable-5-2`, `claude-fable-5-1`, `claude-fable-5` |
| Mythos | `claude-mythos-5-2`, `claude-mythos-5-1`, `claude-mythos-5`, `claude-mythos-preview` |
| Opus | `claude-opus-5-6`, `claude-opus-5-5`, `claude-opus-5`, `claude-opus-4-8`, `claude-opus-4-7`, `claude-opus-4-6`, `claude-opus-4-5-20251101` |
| Sonnet | `claude-sonnet-5-6`, `claude-sonnet-5-5`, `claude-sonnet-5`, `claude-sonnet-4-6` |
| Haiku | `claude-haiku-5-5`, `claude-haiku-4-5-20251001` |

Two IDs carry a date suffix, `claude-opus-4-5-20251101` and `claude-haiku-4-5-20251001`; the other eighteen do not.

**Settings to change on the client and request**

| Setting | Value for Claude |
|---|---|
| Base URL | `https://api.anthropic.com/v1/` |
| API key | A Developer API key from the Claude Console, in place of the OpenAI key |
| Model name | One of the IDs above, for example `claude-opus-5-6` |

**Conditional fourth setting.** The type of key decides whether a header is also needed. When the key is a personal or service account key scoped to the organization, every request has to carry the `anthropic-workspace-id` header. Registering it as a default header on the client covers all requests without repeating it at each call site.